A dress code is an example of a policy topic with no variance between jurisdictions, and for such a topic no state-by-state check is called for. For other topics, Claude is instructed to ask one question of every state or country where the company employs people: "does this jurisdiction have a specific rule on this topic?" That check is the jurisdictional scan, Step 2 of the `policy-drafting` skill in the employment-legal plugin that Anthropic publishes in anthropics/claude-for-legal.